Several people on a marketing team tell their Claude administrator, Hannah, that something about building their own skills in Claude.ai changed last week. Two other admins share the role, and neither remembers touching anything.

Hannah can check the record with the Compliance API. A request to `GET /v1/compliance/activities` lists compliance activities for her tenant, and organization setting changes arrive as `ClaudeOrganizationSettingsUpdated` activities. She looks through each activity's `updates` array for an entry with `type` `"claude_ai_skill_creation_enabled"`, which marks a change to the Claude.ai skill creation setting. The entry's `previous_value` and `current_value` are optional booleans, and either may be null. This entry is distinct from `"claude_ai_skill_publish_policy"`, which tracks the organization skill publish policy and uses string values instead of true or false.